**Live events and stored events in a Managed Agents session**

Two calls in the Anthropic Rust SDK read what happens in a Claude Managed Agents session, which is an agent at work in an environment. Both belong to the beta events resource, and the methods under `client.beta()` add their beta header themselves.

```rust
let events = client.beta().sessions().events();
let mut stream = events.stream(&session.id).await?;   // live
let history = events.list(&session.id).auto_pager();  // stored
```

The first call opens a server-sent events (SSE) stream, which carries only the events that occur after it is opened. The second reads the session's event history, including events that a dropped stream never delivered.

The distinction matters because the live connection and the agent's turn can end at different times. A stream may close while the agent is still working, and `stream.try_next()` may return an error mid-turn. Neither outcome shows that the turn finished. The signals to stop reading are events: a `SessionStatusIdle` whose `stop_reason.kind()` is anything other than `"requires_action"`, or a `SessionStatusTerminated`.

A lossless reconnect uses both calls together. The program opens a new stream with `events.stream(&session.id)`, then reads the history through `auto_pager()` to recover what it missed while disconnected. Since the history can also contain events that the program processed earlier, it keeps a record of the event IDs it has handled and skips any ID already in that record.

Among the Rust clients for cloud platforms, only `platforms::aws` and `platforms::google_cloud` have these methods.